**The `forceLoginOrgUUID` sign-in notice**

Where a device profile sets `forceLoginOrgUUID`, Claude Desktop v4.23118.0 (2026-11-05) added an in-app notice for third-party deployments. It warned that the saved Claude Console sign-in would stop working after a future update because that sign-in's organization was not on the list. The notice could be dismissed, and it displayed the organization's ID to add.